A client service associate notices that one household's review ended with no offer to compare its present holdings against a proposed set, and she asks whether something failed. The portfolio-rebalance-review skill in Claude for Financial Advisors names three cases in which Claude should neither offer nor run that comparison, which is Step 4b. The first is when the Step 2b analytics didn't run, unless the advisor has since agreed to the save that those analytics need, in which case Step 2b runs first. The second is when the advisor asked for analysis only. The third is when Step 4, the rebalance prep, produced no changes worth comparing. A household that is in band across every sleeve, meaning every part of its allocation, has no proposed book to compare against.